**A full permission set for an airport help kiosk**

An airport kiosk answers travelers' questions on the spot, signing its requests to Claude Platform on AWS with SigV4. Its developer needs a custom IAM policy for immediate replies, token counts and model lookups.

Five actions go on workspace ARNs. The account-scoped `ListWorkspaces` and the two AWS STS actions, which the gateway uses to obtain a token for Anthropic, go on `"*"`:

```json
{
  "Version": "2012-10-17",
  "Statement": [
    {
      "Effect": "Allow",
      "Action": [
        "aws-external-anthropic:CreateInference",
        "aws-external-anthropic:CountTokens",
        "aws-external-anthropic:GetModel",
        "aws-external-anthropic:ListModels",
        "aws-external-anthropic:GetWorkspace"
      ],
      "Resource": "arn:aws:aws-external-anthropic:*:*:workspace/*"
    },
    {
      "Effect": "Allow",
      "Action": [
        "aws-external-anthropic:ListWorkspaces",
        "sts:TagGetWebIdentityToken",
        "sts:GetWebIdentityToken"
      ],
      "Resource": "*"
    }
  ]
}
```

`sts:GetWebIdentityToken` can be moved to its own statement with conditions that limit it to gateway calls. A kiosk using an API key would also need `aws-external-anthropic:CallWithBearerToken` on `"*"`.